A customer checking a marketplace bill for a negotiated Claude discount should look at the quantity, not the unit price. The unit, the Claude Consumption Unit (CCU), costs $0.01 USD with or without a discount. Anthropic takes the discount off when it converts token usage into CCUs, so a smaller number is metered. Both Claude in Microsoft Foundry and Claude Platform on AWS handle discounts this way.